**The tools are enabled, so why didn't Claude make any todos?**

*I opted my Agent SDK session in, asked Claude to rename one file, and got zero `TaskCreate` calls. Isn't it supposed to write a todo for every request?*

No, very short or single-step requests may be handled without any todos. With the task-tracking tools present in a Claude Agent SDK session (on by default for Claude Opus 4.7, Claude Sonnet 4.6, Claude Haiku 4.5 and earlier models, opt-in elsewhere), Claude writes todos for most multi-step work. Typical triggers are a task that takes three or more distinct actions, a list of several items supplied by the user, a longer operation where tracking progress helps, and a direct request to organize the work as todos. A prompt such as "build three pages and track progress with todos" fits those cases.